**Message relaying in applications with async tools**

Relaying means that an application passes outside text along to Claude in a `user` message. With async tools on the Claude API, Claude sometimes mistakes such text for the result of a call that is still running, so the relaying code has two jobs. It states where the text came from, and it avoids sending the text as a `user` message on its own. Risky steps still need checks in the application's code.